**Reference: The 13 Tools of the GLG Plugin for Claude**

GLG is a Claude marketplace plugin for working with an expert network. Its listing names 13 tools. Sorted by the subject in each name, they fall into five groups.

| Subject | Tools | Count |
|---|---|---|
| The user's own calls | My Calls, Search My Calls, Get Call Transcript, Download Call Transcript | 4 |
| The library | Search Library, Library Transcript, Download Library Transcript, Library Event Details | 4 |
| Experts | Search Experts, Expert Profile | 2 |
| Event responses | RSVP to Event | 1 |
| Projects and account | My Projects, My Account | 2 |

Calls and the library are the two largest groups, and together they account for eight of the 13 tools. The other five cover experts, events, projects and the account.

The names can also be sorted by their first word:

- **Search** begins three names: Search Experts, Search Library and Search My Calls.
- **My** begins three names: My Calls, My Projects and My Account.
- **Download** begins two names: Download Call Transcript and Download Library Transcript.
- **Library** begins two names: Library Event Details and Library Transcript.
- **Get**, **Expert** and **RSVP** each begin one name: Get Call Transcript, Expert Profile and RSVP to Event.

Two names mention events, namely RSVP to Event and Library Event Details. Four mention transcripts: Get Call Transcript, Download Call Transcript, Library Transcript and Download Library Transcript.